**Checking the download before typing any commands**

A contractor prototyping a construction-site report writer unpacks the server download and notices that it has no folder named `compose`. The tempting workaround is to adapt the setup commands until something runs.

For self-hosted Claude Managed Agents, the missing `compose` directory identifies the problem: the release archive holds an earlier release, and the commands of the Docker Compose quickstart, which starts a development stack on one machine, don't match it. Ask the Anthropic account team for the current release. That team also handles requests for access to self-hosted Claude Managed Agents.

The case is different when the earlier release is already deployed and running. Moving a running deployment to the current release is covered by the upgrade procedure for self-hosted Claude Managed Agents.